**My understanding is that the next-steps options at the end of a litigation-legal demand intake are a fixed menu of five. Is that right?**

No. In Anthropic's claude-for-legal repository, the `demand-intake` skill of the litigation-legal plugin tells Claude to close with a next-steps decision tree, following the `## Outputs` section of the plugin's CLAUDE.md configuration file. There are five default branches: draft the X, escalate, get more facts, watch and wait, and something else. The skill describes these as "a starting point, not a lock-in" and instructs Claude to customize the options to what the intake just produced.

Choosing among the branches is left to counsel. In the skill's words, "The tree is the output; the lawyer picks."